**`task_budget` belongs to the Messages API**

`task_budget` tells Claude how many tokens it has for a full agentic loop, the series of thinking, tool calls, tool results and output that precedes the next human response. It is a beta feature of the Messages API. A request must name a supported model, such as Claude Opus 5.6 or Claude Sonnet 5.6, and carry the beta header `task-budgets-2026-03-13`. Three Anthropic products lack the feature: Claude Code, Cowork and Claude Managed Agents. Managed Agents has its own mechanism for capping spend, called session budgets.